The 1-hour prompt cache held cost almost constant as pauses increased in Anthropic's 20-issue triage job on Claude Sonnet 5, whose cache reads are priced at $0.20 USD per million tokens (the read price differs by model). The 5-minute cache started cheaper and then climbed. Cost per session on the Messages API:

| Turns paused | 5-minute cache | 1-hour cache |
| --- | --- | --- |
| None | $0.60 USD | $0.70 USD |
| 5% | $0.69 USD | $0.70 USD |
| 10% | $0.99 USD | $0.71 USD |